**Q: For the contact tracking idea in the email agent demo, does it only notice mail that comes in?**

Outgoing mail counts too. In the Contact Relationship Tracker example of the UI State and Components Specification for the email agent demo in anthropics/claude-agent-sdk-demos (a design spec, not a record of shipped behavior), `contact-tracker-listener.ts` updates the state on every email sent or received. The state ID is `contact_tracker`, and its initial state is `{ contacts: {} }`. You can view it as an interaction history timeline (`contact-timeline.tsx`), a frequency heatmap (`contact-heatmap.tsx`) or a graph of relationships (`contact-network.tsx`). Its actions are `add-contact-note.ts` for notes, `set-followup-reminder.ts` for reminders and `update-contact-importance.ts` for changing a contact's importance level.